**Can I count on a `text` block before every `wait` call for my status display?**

No. In the async tools feature of the Claude Messages API, your application answers a slow call with a `tool_result` whose `status` is `"running"`, and Claude calls the wait tool when it has nothing else to do or say until a result arrives. Claude may write something first, such as a remark that the tests are running. That text doesn't always reach your application as a `text` block.

A status display that assumes the block is present will sometimes have nothing to show. Write the code that handles a `wait` response so that it also works when the response contains no `text` block. Your application already tracks which calls are running, since the API doesn't report that.